Detection quality, a faster path from finding to fix, and turning scans into ongoing coverage are the three subjects on which Anthropic says it drew lessons from hundreds of teams. Those teams took part in a preview of the company's product that scans a codebase, validates findings and generates patches, Claude Security. Anthropic's webinar "Claude Security: Putting Claude to Work for Defenders" includes these preview lessons among the things viewers will learn.